Installs keep failing for a game studio's tools lead. Her exporter renders an entire SDK into one Claude Code plugin folder, and the result is well past the 256 MiB that Claude Code will copy.

Link mode on the marketplace's `command` plugin source, the kind whose shell command prints the plugin directory, is meant for a directory too large to copy. Claude Code fills the plugin's cache entry with a link to each top-level entry of the printed directory and loads the files in place. Nothing is copied, file contents aren't hashed, and the copy-mode limits of 256 MiB and 20,000 entries don't apply.

```json
{
  "name": "sdk-export",
  "source": {
    "source": "command",
    "command": "my-tool claude-plugin-path",
    "mode": "link"
  }
}
```

Claude Code refuses to install a link-mode plugin on Windows. Her Windows users need `"mode": "copy"`, which brings the size limits back.